Authentication for the Claude Code Analytics API follows the rules of Anthropic's Admin API, since its endpoints are part of that API. A caller can present a Console Admin API key or an access token that carries the `org:admin` scope. A personal or service account key scoped to the organization is also accepted. The API won't accept any key whose scope is limited to a single workspace, and workspace keys fall into that group.